**Architecture decision record: where the self-hosted worker runs**

*Status:* Accepted.

*Background.* Our agents run on Claude Managed Agents, a beta product that uses the header `managed-agents-2026-04-01`. Their cloud sandboxes use `limited` networking, and `api.anthropic.com` is in `allowed_hosts`, the setting that controls which hosts sandbox code can reach. One proposal was to start our self-hosted worker as a process inside that sandbox, so that we would have one less machine to operate.

*Constraints.* The Claude API rejects some calls that originate in cloud sandboxes with `limited` networking. Running a self-hosted worker inside such a sandbox is one of the setups these restrictions affect.

The proposal argued that the allowlist entry settles the matter. It does not. The restrictions apply precisely when `allowed_hosts` lets sandbox code reach `api.anthropic.com` and that code calls the Claude API, which describes this worker. The entry does not guarantee that the API accepts what arrives.

The proposal also cited a prototype that ran without errors. We gave that result little weight for two reasons. Some errors reach sandboxes in stages, and the API accepts many affected calls before December 14, 2026. A clean run today therefore does not show that the same calls will be accepted later.

*Decision.* The worker runs outside the sandbox. Moving a call out of the sandbox is how an affected call keeps working.

*Consequences.* We operate the worker on our own infrastructure. Any other affected Claude API calls that we find in sandbox code get the same treatment, and they move before December 14, 2026, whether or not they have failed yet.